**The `(plan_text, source_description)` return value**

`extract_plan_from_messages`, `extract_plan_from_write_tool` and `extract_plan_from_claude_dir`, the Python helpers that recover a Claude Agent SDK plan-mode plan in the Claude Cookbook chief of staff notebook (September 2025), all return a tuple of `(plan_text, source_description)`. The second item tells the caller where the plan was found. Labels include "message stream", "full message content (fallback)", "Write tool capture" and "Write tool capture (no XML tags)". Both items are `None` when nothing is found.

```python
def extract_plan_from_messages(
    plan_content: list[str], min_fallback_length: int = 500
) -> tuple[str | None, str | None]:
```